**`.mcp.json` in Claude Code**

`.mcp.json` is the file where Claude Code's project-scoped Model Context Protocol (MCP) servers are defined. It can be checked into source control along with the rest of the repository. The file is not a complete inventory, however. MCP servers at other scopes are configured outside the repository, as are claude.ai connectors, and plugins can add servers as well. A reviewer who reads only `.mcp.json` therefore hasn't seen every server that a Claude Code session can load.